**Last I tried, Claude Code wouldn't let me `/resume` a background session that was still running. I had to use `claude attach`. Still the case?**

That was the behavior before v2.1.285, when Claude Code refused and told you to open the session with `claude attach` or stop it first. From v2.1.285 on, `/resume` opens a running background session directly, whether you choose it in the picker or give its ID or name. Your current conversation is moved to the background, and your terminal attaches to the running session.

The conversation you stepped away from isn't lost. Press `←` while the prompt is empty to go back to agent view, and you'll find it listed there.